# Threat model entry: handling a Verification Portal enrollment URL

**Asset.** The asset is the `url` that the Claude API returns from `POST /v1/user_profiles/{id}/action_urls`. It lets an end customer link a user profile (the ID that identifies their traffic on our platform) to an Anthropic organization. The response has `type` `"user_profile_action_url"`, an `expires_at` timestamp and a URL such as `https://portal.anthropic.com/enroll?enrollment_token=...`.

**Risk 1: the link reaches the wrong person.** Whoever has the link can use it until it expires. *Control:* deliver it only to the end customer it was made for, and address it to an admin or owner of their Anthropic organization, since no other role can link a user profile.

**Risk 2: we assume a link is single-use.** It isn't. The same link can be opened repeatedly up to its expiry.

**Risk 3: we assume a new link revokes the old one.** Each call returns a fresh link and leaves earlier ones working. *Control:* never treat regeneration as cancellation.

**Risk 4: the link goes stale before use.** It lasts until `expires_at`, about an hour after creation. If that time passes before an admin or owner opens it and logs in, the portal displays **This invitation has expired** and tells the customer to ask us for another. *Control:* create the link on demand, such as on a button click, and not ahead of time for an email that may be read later. Replace an expired link by creating a new one.

**Risk 5: our code depends on the URL's structure.** The format can change. *Control:* treat the URL as opaque; don't parse it or build one.